How can a test engineer trust thousands of lines of AI-written code that she will never read line by line? Her manager wants evidence before the team relies on a new model.

Ramp CTO Rahul Sengottuvelu described a method in Office Hours with Boris Cherny. When he first got Fable, he looked for a use case that Ramp could empirically verify. It had to be a large piece of code that Fable wrote and he hadn't read. It also had to sit in a non-product place, so he chose CI (continuous integration), in Ramp's testing suite. There he could produce a lot of data and check whether the code acted as it should.

At the time of the interview, he said, Ramp had been running it in shadow for a few weeks, and it had been consistently faster than Ramp's current implementation.